Priya is a freelance iOS developer who has been hired by a furniture retailer to add customer support to its shopping app. She has never worked with Zoom's support tools and wants one outline of what happens from setup to shutdown before she estimates the job.

The partner-built Zoom plugin in Anthropic's knowledge-work-plugins GitHub repository has such an outline. The plugin is a Claude plugin for planning, building and debugging Zoom integrations, and its contact-center skill includes an iOS SDK lifecycle reference for the Zoom Contact Center SDK. The file is `partner-built/zoom-plugin/skills/contact-center/ios/concepts/sdk-lifecycle.md`.

It covers five stages: context initialization, service initialization, app lifecycle bridging, the rejoin flow and cleanup. Priya can list those five as the parts of her estimate, since each one has its own steps or method names in the reference.